`storage_verification_failed` appears in `error.details.error_code` of a 400 error when a check fails on the Admin API request that activates External Storage for a Google Cloud Storage bucket. External Storage is the bucket you register as customer-owned storage with Enterprise Frontier Safeguards (EFS), in beta. Do what each `message` in `error.details.failed_checks` says. If you apply the setup again, wait 10 minutes, and then send the request again. When a `message` says to create new External Storage, activate the new one instead.